Engineers at a logistics firm keep forwarding the same message to Devon, who operates their Claude Code hosts: `The server has refused to renew this session's access to the model`. Devon already knows about the refusals and wants the notice kept out of people's sessions.

The message is posted by the self-hosted runner, the process that executes cloud sessions on the firm's machines. Devon can silence it in the runner's environment:

```bash
export CLAUDE_RUNNER_DISABLE_RENEWAL_WARNING=1
```

With `CLAUDE_RUNNER_DISABLE_RENEWAL_WARNING` at `1`, the runner doesn't post that line in a session. The setting also affects timing: after each refusal, the runner waits until the next scheduled renewal before it asks again. The variable is unset by default and requires Claude Code v2.1.319 or later. Self-hosted environments are in public beta on Team and Enterprise plans.